**Proving that a user authorized an agent's payment**

When an agent initiates a payment, a reviewer needs evidence that a user approved it. The Claude Cookbook's fraud-review agent for Claude Managed Agents relies on signed digital objects that reveal tampering and link into a chain that can be audited. There are two kinds, the Checkout Mandate and the Payment Mandate. Both come from an open protocol for agent-driven commerce named the Agent Payments Protocol, abbreviated AP2.